**My Claude Code plugin's README already explains installation. Must I use the exact line that `claude plugin validate` suggests?**

No. The `Advice` block (Claude Code v2.1.295 or later) flags a README with no marketplace install line, and a line you already wrote can count. It needs `plugin install`, or the short form `plugin i`, followed on the same line by either `<plugin>@<marketplace>` or the plugin's name and `--marketplace <source>`. Both the `/plugin` and `claude plugin` spellings are accepted. Either of these lines qualifies:

```text
/plugin install deploy-helper@acme-tools
/plugin install deploy-helper --marketplace acme/tools
```